`prompts/00-feasibility.md` is the first prompt of the Claude Code Migration Kit. The user fills its placeholders and pastes it into Claude Code in the target repo. It produces a read-only report containing the case for leaving, three committed calls (structure-preserving or redesign, what verification costs, whether the tests survive), a sketch of the six steps for that repo, and a verdict. "Don't migrate" counts as a valid outcome. Nothing else in the kit matters until the report says go, and prompts `01`–`06` are then worked in order, one gate at a time.